**Remote sessions (Compliance API)**

Remote sessions, as Anthropic's Compliance API defines them, are Cowork sessions that run in Anthropic-managed cloud environments. The List remote sessions endpoint returns them:

```
GET /v1/compliance/apps/sessions/remote
```

Its scope is the set of organizations that the key may read. Local sessions are listed separately, at `GET /v1/compliance/apps/sessions/local`.